A team deciding whether a revised prompt beats the old one in a Claude API application needs an eval with enough signal to register that change. It also needs cases whose requests and standards of correctness hold up, and a case set that, taken together, can tell the two versions apart. An eval health audit tests the first need under the heading "can it detect the change you're after" and the others under task design.